**Adopting a schema without giving up existing workflows**

A pipeline might process thousands of invoices at a 50 percent discount, measure the tokens in a request, and receive some answers piece by piece. None of those habits has to end when the team begins requiring schema-following responses from Claude. The discount at scale comes from batch processing, the measurement comes from token counting (which skips schema compilation), and piecewise delivery comes from streaming. Claude structured outputs work with all three.